**Thinking blocks in follow-up tool-use requests**

Thinking blocks are content blocks in a Claude response that carry a `thinking` value and a `signature`. A Model Context Protocol (MCP) client that replays Claude's assistant turn alongside tool results has to return these blocks exactly as received, with the signature. Otherwise the API rejects that request. The Ruby MCP client tutorial, which uses `claude-haiku-5-5` (a model that thinks adaptively unless told otherwise), copies both fields untouched:

```ruby
when Anthropic::Models::ThinkingBlock
  { type: "thinking", thinking: block.thinking, signature: block.signature }
```